# The life of a session in the Zoom Video SDK UI Toolkit

A web session built with the Zoom Video SDK UI Toolkit, a ready-made video chat interface, can be followed through five stages. Each has its own methods on the `uitoolkit` object.

**Subscribing.** The app registers callbacks for the two session events.

```javascript
uitoolkit.onSessionJoined(() => {
  console.log("Session joined");
});

uitoolkit.onSessionClosed(() => {
  console.log("Session closed");
});
```

**Joining.** A call to `uitoolkit.joinSession(sessionContainer, config)` starts the session. The first argument is a DOM element such as a div, and the second carries `videoSDKJWT`, `sessionName`, `userName`, `sessionPasscode` and the component toggles in `featuresOptions`.

**Adjusting what is visible.** One method, `uitoolkit.hideAllComponents()`, hides everything and takes no argument. Four components have their own show and hide pair, and each of those methods is given a container.

```javascript
uitoolkit.showControlsComponent(container);
uitoolkit.hideControlsComponent(container);
uitoolkit.showChatComponent(container);
uitoolkit.hideChatComponent(container);
uitoolkit.showUsersComponent(container);
uitoolkit.hideUsersComponent(container);
uitoolkit.showSettingsComponent(container);
uitoolkit.hideSettingsComponent(container);
```

**Closing.** Passing the container to `uitoolkit.closeSession(sessionContainer)` ends the session.

**Unsubscribing.** Listeners are removed with `uitoolkit.offSessionJoined(callback)` and `uitoolkit.offSessionClosed(callback)`.

In React, the joining and closing stages fit into a single `useEffect`. A ref from `useRef` points at the container div, the body of the effect calls `uitoolkit.joinSession(containerRef.current, config)`, and the cleanup function calls `uitoolkit.closeSession(containerRef.current)`. The example in the partner-built Zoom plugin's reference checks that `containerRef.current` is set before each call and lists `[jwt, sessionName, userName]` as the effect's dependencies.